**On Bedrock, Claude was billed like any native AWS service. After switching to Claude Platform on AWS, where do I manage the subscription?**

In AWS Marketplace, at `https://aws.amazon.com/marketplace`. That is where a Claude Platform on AWS customer manages both the subscription and its billing. AWS remains the invoicing party after the switch, but the billing channel changes from a native AWS service to AWS Marketplace.

For prices, look at the Claude Platform on AWS part of Anthropic's pricing page, which includes the Claude Consumption Unit rates for this offering. Negotiated discounts and AWS Marketplace private offers don't transfer automatically from Bedrock, so set up commercial terms with your Anthropic account representative. Usage and cost can be viewed in the Claude Console, which you sign in to through the AWS Console.